An engineering manager leads a team split between Lisbon and Singapore and wants key product metrics waiting in the channel each morning. She has two worries: "morning" means different hours to different people, and a long daily post would be skipped.

Both are settled in how she words a Claude Tag routine, which is a scheduled job in which Claude runs a data warehouse query and posts the chart. Naming the format keeps each post short, and naming the time zone pins down when it goes out. Her request reads: "@Claude every morning at 9:00 Lisbon time, post yesterday's signups and active users as one chart with a single line of summary." The team's data warehouse must be connected for Claude to run the query.